**We're seeing an MCP vulnerability exploited right now. Is there an emergency channel that's separate from the normal process?**

The channel is the same one. In the Model Context Protocol (MCP) project, a private advisory on the affected repository is also the emergency security reporting mechanism, and it is how you report actively exploited vulnerabilities and severe incidents. Open it at `github.com/modelcontextprotocol/<repo>/security/advisories/new`, with the affected repository's name in place of `<repo>`. What changes is how you begin: state at the start of the report that the vulnerability is being actively exploited, or that an incident is under way. Even in an emergency, do not post the problem in public issues, discussions or pull requests.